The data-consolidate skill is the part of the Claude for Manufacturing plugin that joins a plant's scheduled exports and connector data into one working dataset. The data it covers includes ERP (enterprise resource planning) items from NetSuite or Infor M3, sales orders, production work orders, purchase orders, inventory and routings.